**`idleCompaction`: turning it off for VS Code and desktop sessions**

The `idleCompaction` setting in Claude Code controls whether a long conversation you've stepped away from gets replaced with a summary. For sessions in the VS Code extension's chat panel or the desktop app, disable it by setting the key to `false` in `~/.claude/settings.json` on the machine or WSL distribution where the session runs. Another settings file works too. The key requires Claude Code v2.1.290 or later.

```json
{
  "idleCompaction": false
}
```